A technical writer on a Windows laptop wants a very long block of release notes passed to a script, and Claude Code tries to do it in one enormous command line. The command is rejected. On Windows, Claude Code reports this problem with one of two messages:

```
it is too long to hand to PowerShell on Windows
```

```
on Windows, one this long runs only if it can be checked whole
```

Both messages are about the length of the command, and both have the same remedy. Ask Claude to put the long text in a file and then run a short command. The writer replies, "Save the release notes to a file first, and run a short command that uses that file," which keeps the long text off the command line.